Kwame uses auto mode in Claude Code and wanted to add one rule of his own about his team's staging servers. He learned that supplying a custom list replaced the built-in rules, so he began copying rules into his settings by hand to rebuild what he had lost.

Claude Code 2.1.118, released April 23, 2026, offered a shorter route. Including the string `"$defaults"` in `autoMode.allow`, `autoMode.soft_deny` or `autoMode.environment` added custom rules alongside the built-in list in place of replacing it.

Kwame can delete his hand-copied entries, put `"$defaults"` in the setting that he customizes, and keep his staging rule next to it. If he customizes more than one of the three settings, he should include `"$defaults"` in each one whose built-in list he wants to keep.